Three mods, meaning Claude Code plugins with a hooks module, are shared as personal setups in Anthropic's anthropics/claude-code-playground repository. They are offered as-is, and the repository says of its Claude Code setups that they are "not recommendations." The three are named `token-weather`, `replay-theater` and `blast-radius`, and all of them sit in the `claude-code/mods/` folder.